Two teammates test the same Claude Code plugin. Omar's terminal ends with a web link to the results, while Grace's shows no link, and she wonders whether her run broke.

Both runs are fine. `claude plugin eval` (Claude Code v2.1.269 or later) writes an HTML report, `report.html`, to disk. Omar is signed in with a claude.ai subscription and artifacts are available for his account, so Claude Code also publishes the report as a private artifact and prints `Published: <url>`. Grace authenticates with an API key, one of the situations where no `Published:` line appears, and her local file is the report.

If Omar wants only the local file, he passes `--no-publish`:

```bash
claude plugin eval . --no-publish
```

A run that a Claude Code session started also stays local unless the command includes `--publish-report`.